The "Upgrade plan" button in Claude is where the move to the Pro plan begins. To reach it, click your initials or name in the lower left corner of Claude, select "Settings" from the menu, and open Settings > Billing, which lives at claude.ai/settings/billing. Clicking "Upgrade plan" there takes you to the upgrade page. Paid plans are only available to users physically located in one of Anthropic's supported locations.